An engineer tuning a PHP translation pipeline for product manuals has timed the pauses between repeated Claude API attempts, and they are not always the same length. He also saw one server error that was never tried again, though 5xx statuses are normally retried.

Both observations fit how the Anthropic PHP SDK treats response headers. When a response carries `x-should-retry`, with a value of `true` or `false`, that header decides whether another attempt happens, and it takes priority over the status code. A 5xx response marked `false` is therefore left alone. The length of the pause comes from the `retry-after` header: the SDK waits for the time given there. Without that header, it falls back to a short exponential backoff, meaning brief delays that grow from one attempt to the next.